"What do I have to create first?" asks a developer at a veterinary-clinic scheduling company, who wants an appointment-reminder worker to reach the Claude API using its cloud identity. So far only the identity provider has been registered, and the worker cannot sign in yet.

Workload Identity Federation needs three resources configured in the Claude Console before any workload can federate:

- A **service account** (`svac_...`), the non-human identity that the worker acts as.
- A **federation issuer** (`fdis_...`), which registers the OpenID Connect identity provider. This is the piece already in place.
- A **federation rule** (`fdrl_...`), which binds the issuer to the service account.

Read together, the three say: "tokens signed by issuer X, with claims that look like Y, may act as service account Z." The developer still has to add the service account and the rule that connects it to the issuer.